A new deployment pipeline is taking over from manual runs at a customer-survey company. The engineer migrating the jobs copies the Terraform configuration but misses one input that a colleague had always typed by hand.

For customer-owned storage on Amazon S3, the Enterprise Frontier Safeguards (beta) feature that uses a bucket in your own cloud account, that input matters. `review_expiry_days` is the number of days after which Safety Case files and your team's responses expire, and it has to be passed on every Terraform apply. An apply without it goes back to the default of 2,555 days.

The team had chosen 5,000. A pipeline run that omits the value would lower it to 2,555, and because a new number also covers files already in the bucket, that can expire older files and remove earlier versions. The pipeline must pass `review_expiry_days` each time.